While wiring Claude into a Java chat feature for a gardening forum, a developer finds that the project already has its own `Message` class. The editor's auto-import keeps choosing the forum's version, and several other names stay unresolved.

A basic request with the Anthropic Java SDK uses five imports:

```java
import com.anthropic.client.AnthropicClient;
import com.anthropic.client.okhttp.AnthropicOkHttpClient;
import com.anthropic.models.messages.Message;
import com.anthropic.models.messages.MessageCreateParams;
import com.anthropic.models.messages.Model;
```

`AnthropicClient`, the type that holds the client, is in `com.anthropic.client`. `AnthropicOkHttpClient`, used to create that client with `fromEnv()` or `builder()`, is one level deeper in `com.anthropic.client.okhttp`. The remaining three share the `com.anthropic.models.messages` package: `MessageCreateParams` describes the request, `Model` supplies constants such as `Model.CLAUDE_OPUS_5_6`, and `Message` is what `client.messages().create(params)` returns. The forum's Claude-calling file needs the `com.anthropic` `Message` in place of the local one.